The `model_usage` object travels on the `span.model_request_end` event in Claude Managed Agents and gives token counts for a model request, which makes it the field for per-request cost tracking and efficiency analysis. It lists cache creation input tokens, cache read input tokens, input tokens and output tokens. In this example, 6656 tokens were read from cache, none were written to it, and the output came to 727 tokens:

```json
"model_usage": {
  "cache_creation_input_tokens": 0,
  "cache_read_input_tokens": 6656,
  "input_tokens": 3571,
  "output_tokens": 727
}
```